Halfway through an afternoon, a data analyst could no longer reach the report-building job she had sent to the background in Claude Code. She feared that two hours of back-and-forth were gone.

The error she saw, `terminal host process died`, concerns the process that runs the terminal, and the conversation itself survives. Every Claude Code background session has its terminal running in a host process under the background service. The error means that this process died while the service still held its connection, which left the session unreachable.

Her conversation is saved. Pressing `Enter` on the failed row in agent view restarts the session on a fresh host process and resumes the conversation. Rows that run a shell command are the exception: their output is gone, and Claude Code doesn't rerun the command.